**Q: I've been fiddling with Claude Code's auto mode configuration and honestly I've lost track of what I changed. Is there a way to get back to how it started?**

There is a command for it, added in Claude Code 2.1.212. It restores the default auto-mode configuration:

```bash
claude auto-mode reset
```

The command shows a confirmation prompt before it resets anything. If you are already sure and don't want to be asked, pass `--yes`, which skips that prompt:

```bash
claude auto-mode reset --yes
```

Both forms restore the same defaults, and the flag only removes the confirmation step.